Three kinds of company call for "fundamentally different deal approaches": one that is public and widely held, one controlled by its founder, and one backed by a private equity sponsor. The underlying point is that how a business is owned bears directly on how complex a transaction will be. This view belongs to the Investment Banking / M&A reference, `ib-ma.md`, in the tear-sheet skill of S&P Global's partner-built plugin in anthropics/financial-services.